When a warehouse holds several plausible candidates for one concept, each implemented slightly differently, an analytics agent asked about "revenue for product X" may not find the one correct table, column and metric definition. This mapping failure is by far the most common way such agents go wrong, according to Anthropic's data team. Josh Cherry, Clement Peng, Johanne Jiao, Justin Leder and Chen Chang reported the finding on June 3, 2026 in the article "How Anthropic enables self-service data analytics with Claude."